A design-feedback tool adds a button for connecting a Claude account so that agencies pay for their own usage. Support tickets follow: a junior designer can't approve, and someone else linked from the wrong login.

Linked billing, a Claude Platform OAuth beta feature, requires approval from a person with the Admin or Billing role in the customer's Claude organization. The tool should explain three things before real customers link. First, it states who can approve, so the agency sends someone with one of those two roles. Second, it shows beside the button which account in the tool is being linked, such as the agency's team name. Third, it asks the approver to check the Claude account displayed on the approval page. That check matters because the code exchange response doesn't say which organization the customer linked.